Weeks of reading PDFs, and the same questions put to the professor each semester: that is how Anthropic's legal-clinic plugin describes the traditional way new law clinic students get up to speed. By its account, a law school clinic's whole workforce leaves every semester, and the newcomers are not useful until they know procedures, case management, filing conventions and practice-area basics. This is the reasoning given for ramp, the plugin's onboarding skill in the anthropics/claude-for-legal repository.